The figure of 700+ connectors, together with support for complex, multi-step workflows, is what one listing in the Claude marketplace cites when it claims that its plugin can handle virtually any automation a business needs. The number and the claim are the listing's own statements, and the plugin that they describe is Tray.ai.